Claude models are not trained on enterprise data unless Anthropic has explicit permission to use it. This is the answer for an organization that considers Enterprise Frontier Safeguards (EFS), the beta Zero Data Retention offering for eligible organizations using Claude's most capable models, and asks whether its data will be used for training.